The send-mode gate of the ip-legal takedown skill (anthropics/claude-for-legal) asks for four confirmations before a DMCA takedown notice leaves:

1. The user owns the copyright or holds an exclusive license with takedown authority.
2. The accused use is not authorized, and licenses, grants and any prior consents have been checked.
3. Fair use was considered per *Lenz v. Universal*, and the conclusion is on the record.
4. Whoever has authority to sign approves sending.